Expiration is a one-time choice for a Claude Developer API key: you pick it on the Claude Console's API keys page (`platform.claude.com/keys/api-keys`) at creation and can't change it later. The options are a preset of 3 hours, 1 day, 7 days, or 30 days, a custom date and time, or **Never**, meant for keys that you keep in a secrets manager and rotate yourself. An organization's maximum expiration policy, where one exists, limits presets and custom dates to that maximum and removes **Never**.